**Say I run two turns on Claude Fable 5.1, one on Claude Opus 5.5, then return to Fable 5.1. Which thinking does each model see?**

Assume you send one full history to the Claude API throughout. Preserved thinking decides which returned thinking blocks each model can use, and it plays out like this:

- **Fable 5.1, second turn:** it reads thinking 1 and produces thinking 2.
- **Opus 5.5:** it can't read Fable 5.1's blocks, so thinking 1 and 2 go unread, with no error. It produces thinking 3.
- **Fable 5.1 again:** it reads thinking 1 and 2, its own blocks, plus thinking 3 from Opus 5.5. It then produces thinking 4.

Fable 5.1's blocks are dropped only for the Opus 5.5 request.